**Q: I haven't updated Claude Desktop in ages. Could that be why the iOS simulator view never shows up, and which version do I need?**

It could be. The iOS Simulator pane in Claude Code Desktop, a public beta feature on macOS, requires Claude Desktop v1.24012.0 or later. To update, open **Claude > Check for Updates…**, then restart the app. That version is the minimum for the pane itself, and certain simulators need newer releases: v4.29.0 or later for an iPhone Duo, and v18.35363.0 or later for an Apple TV or Apple Vision Pro simulator. The pane also needs a Mac with macOS 15 or later and Xcode with the iOS platform installed.